**Why a registered header value can't be read back**

A header value registered on a Claude API telemetry destination, such as a collector's authentication credential in `authorization`, never appears in an API response. The values can be written but not read. A telemetry destination is the OpenTelemetry endpoint to which the API delivers an organization's spans, attaching the registered headers each time. To see which headers are configured, look at the returned `TelemetryDestination` object, where only their names are shown, in the field `header_names`.